**Compaction, images and unexplained thread 404s**

*Experienced with the Messages API, new to message threads. Right after a response containing a `compaction` block, my continue request got `thread_not_found`. Coincidence?*

No, that's a known cause in the message threads beta (`message-threads-2026-08-12`). A continue request returns the 404 when the previous response contains a `compaction` block, or when your new messages include one that has a summary.

Other content can do it too, when the stored conversation can't take the addition. The first image in a conversation that had no images can trigger it. With async tools, so can a `tool_result` block with `status: "running"`, or a later `tool_result` block for such a call. Recover by sending the full conversation, with `system` and `tools`, in a new create request.